**Advisor approval of staged actions**

Approval rests with the advisor when Claude lines up an action such as a change to a customer relationship management (CRM) record. Anthropic describes the division of work this way: "Claude prepares briefs and drafts and stages actions like CRM updates for the advisor to approve." That description applies to Anthropic's plugin for advisors, Claude for Financial Advisors.